The notes that a vineyard's irrigation-advice agent keeps about each plot are copied around nightly by a shell script that the developer wrote. The agent runs on Claude Managed Agents with its sandbox on the vineyard's own server, and the script has become one more thing to babysit.

Memory stores are available with Claude Managed Agents self-hosted sandboxes, meaning sandboxes set up with `config: {type: self_hosted}`. Three names are involved when memory stores are used this way:

```
ANTHROPIC_WORK_SECRET
memory_sync_interval
memory_sync_deletions
```

The second and third are settings for memory sync. To move off the script, the developer should plan for `ANTHROPIC_WORK_SECRET` and decide on both settings, taking their accepted values from the Self-Hosted Sandboxes documentation under `https://platform.claude.com/docs/en/managed-agents/` on platform.claude.com. Key custody in a self-hosted sandbox belongs to the customer, here the vineyard.